An executor-plus-advisor pairing of Claude models can end up scoring worse than the executor by itself. This happens when the cheaper executor, which runs the loop, nearly stops asking the frontier advisor for help; reducing effort is enough to shift a pairing from asking on most tasks to hardly any. Leaving the executor to spot difficult cases is a weak fix, since that takes judgment it lacks, so some inexpensive signal has to decide when to ask. The quantity to watch in all this is the consult rate.